**Code review: a Flask endpoint that dispatches on `Mcp-Method`**

The Python handler below is for a Model Context Protocol (MCP) server on the Streamable HTTP transport. It follows the manual dispatch pattern from SEP-2243, a proposal created 2026-02-04 that is Final and historical (the current MCP specification is authoritative).

```python
@app.route('/mcp', methods=['POST'])
def mcp_handler():
    method = request.headers.get('Mcp-Method')
    if method == 'tools/call':
        return handle_tools_call(request)
    elif method == 'resources/read':
        return handle_resources_read(request)
    # ... etc
```

**Comment 1: the shape is right.** One POST route reads the `Mcp-Method` header, which mirrors the body's `method` field, and branches to a handler. A route like `@app.route('/mcp/<method>')` would be native Flask, and SEP-2243 admits that path routing needs minimal configuration in Flask, Express, Django and Rails and that paths are usually logged by default. The proposal still chose headers.

**Comment 2: the extra code is expected.** Flask needs middleware or decorators to pull headers out before routing. A Django version would require custom middleware, and Express would read `req.headers` but need its own routing logic. Go's `r.Header.Get()` and ASP.NET Core's `[FromHeader]` make it easy.

**Comment 3: validation is not visible here.** This server processes the body, so it MUST check that header values, decoded first when Base64-encoded, match the body. Any failure MUST produce `400 Bad Request` with a JSON-RPC error such as:

```json
{"jsonrpc": "2.0", "id": 1, "error": {"code": -32001, "message": "Header mismatch: Mcp-Name header value 'foo' does not match body value 'bar'"}}
```

Confirm that this check exists before approving the change.